A teacher who wants a draft plan audited, sanity-checked or sequence-checked needs something to compare it with. Oak National Academy has a thread-graph, a graph of coherently sequenced units, and each unit records prior knowledge statements. Checking the draft against that thread-graph and those statements is the task of `audit-sequence`, which is included in the Oak National Academy plugin for Claude.